**An unaccounted-for entry under Certificates**

An unaccounted-for entry under **Certificates**, meaning a certificate authority (CA) that nobody can explain, calls for responding to a compromised tunnel on a Claude Enterprise MCP tunnel. The requirement stands even if an Owner (Owner or Primary Owner) has revoked the CA. One entry for a CA that an install lost is treated as accounted for, unless its key could be exposed. For research preview tunnels, these instructions apply on release 3.0.0 or later.